A beekeeping journal app already lets the Claude API condense season-long chats once they pass a size limit. Its developer now wants to trigger the condensing after each hive inspection, and assumes that the beta header already in the code will carry over.

It will not, because each kind of compaction (Claude's server-side summary that replaces older turns) has its own beta header. The existing setup is compaction at a token threshold. The new goal calls for compaction on demand, which needs two things on the request: the `compact-2026-09-04` beta header and the `compaction` parameter at the top level. Both kinds are in beta, and API support is described separately for each, so the developer should confirm that the app's platform supports the on-demand kind. A summarizer written by the developer would need neither header nor parameter, since it runs in the app's own code.